# Runbook excerpt: a cluster with Argo CD and outside workers

**System:** self-hosted Claude Managed Agents on Kubernetes, upgrading to 0.20.0. Argo CD manages the deployment, and some workers run outside the sandbox chart. `$server` already holds the name of the server's Deployment, clients have stopped sending messages, and no session is listed as running.

**Step A. Confirm that automated sync is off.** This must be true before anything is stopped. If left on, Argo CD can undo changes and bring stopped components back.

**Step B. Stop the outside workers' sessions.** Stop each session gracefully. The requests go to the self-hosted server, never to `api.anthropic.com`. Continue only when no work item is `stopping`.

**Step C. Stop the dispatcher, then end sandbox pods.** The dispatcher manages sandboxes. Repeat the block for every environment, replacing only the namespace after `-n`.

```bash
kubectl -n cma scale deployment cma-dispatcher --replicas=0
kubectl -n cma wait --for=delete pod -l anthropic.com/role=dispatcher \
  --field-selector=status.phase=Running --timeout=2m
kubectl -n cma delete pod -l anthropic.com/role=sandbox
```

**Step D. Stop the servers.** This is the last shutdown step, and it follows Step C for all environments.

```bash
kubectl -n cma-server scale deployment/$server --replicas=0
kubectl -n cma-server wait --for=delete pod -l anthropic.com/role=server --timeout=90s
```

**Step E. Back up the database and start the new release.** Sync remains off throughout.

**Step F. Turn automated sync back on.** Both conditions must hold: everything is running again, and what Argo CD deploys from matches what was deployed during the window.